**Two ways past a blocked cloud session launch in Claude Code**

A Claude Code cloud session launched from a local repository can get your code through a GitHub clone or through an uploaded bundle. When the upload failed and the GitHub check only hit a temporary error, a retry shortly afterward can open the GitHub route, and the upload failure then no longer matters. Repeated failures point to the other route: the opening words, such as `Could not upload repo bundle (<error>)`, identify the upload problem, and resolving a fixable one lets the session use your local repository. Both remedies apply to the error "The GitHub App preflight failed transiently".